**Writing an allowlist with no entries in a 3P configuration**

An administrator sometimes needs a key set to a list with nothing in it, for example to allow no plugin MCP servers through `allowedPluginMcpServers` while `managedMcpServers` and organization plugins still connect. Since the Claude Desktop release of 2026-09-17, v2.2553.0, such a value can be authored for that key and also for `allowedWorkspaceFolders`. The place to do it in third-party (3P) deployments is the Setup window.